# `/init`, `/security-review` and the Skill tool

`/init` and `/security-review` are built-in Claude Code commands that are also available through the Skill tool, the tool that Claude uses to invoke skills. They belong to a small group: only a few built-in commands are reachable this way. Other built-in commands, `/compact` among them, aren't available to Claude through the Skill tool.